A market research agent on `claude-mythos-5-2` draws one row per tool call, each with a caption. The developer's code assumes the captions and calls match one to one, and the rows drift out of step whenever a caption is missing.

Those captions are progress updates (beta), the short notes Claude writes as `thinking` blocks before tool calls. A tool call has at most 1 update before it, and Claude can skip any of them. The caption must therefore be optional. The code should look at the block right before each `tool_use` or `server_tool_use` block instead of matching by count.

The developer also wondered whether interleaved thinking had to be on. It doesn't: updates appear with or without interleaved thinking, and one response can contain both. With `display: "updates"` and the `thinking-display-updates-2026-08-18` beta, the `thinking` blocks with text are the updates.